Late on a Friday, a software company's demand manager learns that a launch has slipped. He has to stop or shrink spending on several smaller ad platforms, and on the professional network he also wants to shift dates and audience.

The Windsor.ai plugin for Claude lists a short set of changes for LinkedIn Ads, TikTok Ads, Microsoft Ads, Amazon Ads and ChatGPT Ads: pause or enable, and set budgets. That is enough to halt or reduce spending on all five. LinkedIn Ads goes further in the listing, which says it also covers targeting, schedules and ads built from existing posts.

He can therefore move the schedule and adjust targeting on LinkedIn Ads. For the other four platforms, the listing names only pausing, enabling and budgets. It also says Claude asks for confirmation of each change before running it.